Several plugin command spellings are in circulation that Claude Code doesn't have, so a line copied from elsewhere may be rejected. The reply usually depends on where you typed it. In the shell, `claude` reports `error: unknown command '<name>'` for a bad subcommand or `error: unknown option '<flag>'` for a bad flag. In a session, expect `Unknown command: /<name>`. One exception is `/plugin add <source>`, which opens the `/plugin` panel on its **Discover** tab instead.